# Porting note: MCP credentials and diagnostics in the TypeScript and Python Agent SDKs

Teams that move an agent between the two Claude Agent SDK languages meet the same MCP (Model Context Protocol) concepts under different names. Three of them are compared here.

**OAuth tokens.** In both languages, your application completes the OAuth flow, and the resulting access token goes into the server's `headers`.

```typescript
const options = {
  mcpServers: {
    "oauth-api": {
      type: "http",
      url: "https://api.example.com/mcp",
      headers: { Authorization: `Bearer ${accessToken}` }
    }
  },
  allowedTools: ["mcp__oauth-api__*"]
};
```

```python
options = ClaudeAgentOptions(
    mcp_servers={
        "oauth-api": {
            "type": "http",
            "url": "https://api.example.com/mcp",
            "headers": {"Authorization": f"Bearer {access_token}"},
        }
    },
    allowed_tools=["mcp__oauth-api__*"],
)
```

TypeScript's `mcpServers` and `allowedTools` become `mcp_servers` and `allowed_tools` on Python's `ClaudeAgentOptions`.

**Connection status.** Both SDKs deliver it in the system init message, one of the messages that `query()` yields. TypeScript identifies the message with `message.type === "system" && message.subtype === "init"` and reads `message.mcp_servers` directly. Python tests `isinstance(message, SystemMessage) and message.subtype == "init"` and takes the list from `message.data.get("mcp_servers")`.

**Logging MCP tool calls.** An MCP call shows up in an assistant message as a content block whose name has the prefix `mcp__`. The path to the blocks differs. TypeScript iterates over `message.message.content` and tests `block.type === "tool_use" && block.name.startsWith("mcp__")`. Python iterates over `message.content` of an `AssistantMessage` and tests `hasattr(block, "name") and block.name.startswith("mcp__")`. In either language, printing `block.name` records which MCP tool was called.